One `catch` block receives both the stream failures worth retrying and the errors that the program raised on purpose, so it needs a way to tell them apart. In a TypeScript loop over Claude's streaming beta tool runner, intentional halts cover a cut-off tool input and output that never matched its schema (`schema_enforcement_failed`). Giving them their own error type, such as `TruncatedToolInput`, lets an `instanceof` test send them upward without a retry.

```typescript
class TruncatedToolInput extends Error {}

if ((message.stop_reason as string) === "schema_enforcement_failed") {
  throw new TruncatedToolInput("output never matched the schema");
}

// catch (err)
if (err instanceof Anthropic.APIError || err instanceof TruncatedToolInput || attempt >= 2) {
  throw err;
}
```